"Claude Rearview Roadmap Review: October 2026" had an announced agenda that Anthropic listed under the heading "What you’ll learn". Among its items, the webinar was to cover which recent launches were ready to turn on and the admin settings that came with them. It was to go over what had changed across Claude apps, enterprise controls and the Claude Platform. Attendees were also to learn where to find setup guides for everything covered.